Bird's listing in the Claude marketplace offers two starter prompts for its communications plugin. As a good first ask it proposes "Send me a test email and tell me the moment it's delivered." For people who are building an agent, it proposes a different request to Claude: "Claim yourself an email address and reply to whatever arrives."